A request from Claude's sandbox may reach your system without an identity token for Claude Tag if an allowed domain covers the same host as the federated connection. Separately, tokens aren't issued at all before an admin connects the system under **Federated agent access** and applies the connection to the channel, because there is nothing to match. The matching is based on the request's destination and considers connections that apply to the channel. Agent Proxy performs it.